**Q: I'm setting up the merchant agent from Anthropic's `commerce-agents` repo, and I don't have a memory store yet. I take it I can't create a `MerchantAgent` until I build one?**

You can create it now, because `memory_store` is optional, and so is `client`. The constructor in `merchant_agent_runtime` takes `backend`, which is your deployment's `MerchantBackend`, along with a `skills_dir` and a `MerchantAgentConfig`:

```python
from pathlib import Path

from merchant_agent import MerchantAgentConfig
from merchant_agent_runtime import MerchantAgent

agent = MerchantAgent(
    backend=your_backend,                       # your MerchantBackend
    skills_dir=Path("merchant-agent/skills"),
    config=MerchantAgentConfig(brand_name="Your Store"),
)
```

When the store exists, pass it as `memory_store=your_store`; it should be a `commerce_common.memory.MemoryStore`. A custom client goes in as `client=your_client`, and `docs/deployment.md` covers that argument.